Prospecting, lists, messaging, CRM integrations, admin and billing are the LinkedIn Sales Navigator topics that one Claude marketplace plugin sets out to explain. Its content on these subjects comes from paraphrased notes on Sales Navigator's help articles, and it is independent of LinkedIn, with which it is not affiliated. Khalid Saidi is the author, and the plugin is listed under the name Sales Navigator Guide by Khalid Saidi.